**Comparing OpenSEO's Advertised Tasks with Its Tool Names**

The OpenSEO plugin for Claude handles search engine optimization (SEO). Its Claude marketplace listing describes the plugin in two ways: a short sentence about tasks and a list of tool names. The sentence says that users can do keyword research, competitor research, backlinks, site audits "and much more," and a further line mentions integrations such as Google Search Console and Google Analytics. The table sorts part of the tool list by what the names refer to.

| Area | Tools | Named as a task in the description? |
|---|---|---|
| Site audits | `get_audit_issues`, `get_audit_pages`, `get_audit_status` | Yes |
| Backlinks | `get_backlinks_overview`, `get_backlinks_profile` | Yes |
| Competitors and domains | `find_serp_competitors`, `get_domain_overview`, `get_domain_keyword_suggestions` | Competitor and keyword research are named |
| Rank tracking | `create_rank_tracker`, `add_rank_tracking_keywords`, `estimate_rank_tracker_cost` | No |
| Business | `get_business_profile`, `get_business_reviews`, `get_business_updates` | No |
| Projects | `create_project` | No |

Three terms in the table need a definition. A backlink is a link from another website to a given site. SERP stands for search engine results page. Rank tracking means following where a site appears in search results for chosen keywords.

Site audits and backlinks match most directly, with three tools for the first and two for the second. Rank tracking, business information and projects appear in the tool list even though the task sentence does not name them. The verbs differ too: the audit, backlink, domain and business tools all begin with `get`, while the rank tracking tools begin with `create`, `add` and `estimate`.